**Chicken-and-egg problem with a brand-new workspace**

*I'm stuck in a loop. Our AWS KMS key for Anthropic CMEK only allows listed workspaces, so a new workspace's ID has to be in the policy first. But the workspace doesn't exist yet. How do I get out of this?*

Creating the workspace and attaching the customer-managed encryption key (CMEK) are separate steps, and the policy edit goes between them:

1. Create the workspace without the key.
2. Copy its compartment ID, either from the Claude Console's Data retention page or from `compartment_id` in the Get Workspace response.
3. Add that ID to the `kms:EncryptionContext:anthropic:compartment_uuid` list in the key policy.
4. Attach the key to the workspace.

Keep step 3 ahead of step 4, because a workspace that isn't listed can't use the key.